Managing a mergers and acquisitions (M&A) data room from within Claude is the job of a plugin in the Claude marketplace. The plugin links Claude to a virtual data room the user has on Datasite, so that work on that deal workspace can be done through natural language. In the marketplace, the plugin is listed under the name Datasite.